Anthropic's customer story on IFS Nexus Black frames the challenge this way: industrial companies need AI that works in their actual operating environments. It gives three examples. Engineers can't type into a chatbot while wearing gloves, offshore wind farms need systems that function without signal, and manufacturing plants need solutions that work with their 40-year-old machinery. The story adds that a single mistake in these settings can prolong a power outage, shut down a production line or cost millions in wasted inventory.